A group of volunteers has written a Model Context Protocol (MCP) library for a language they love, and they want it listed among the project's official libraries. They are unsure who could say yes.

The MCP SDK Working Group manages the official SDK roster: it evaluates proposals to add a new official MCP SDK, and it also evaluates proposals to retire an existing one. The decision has two stages. First the working group has to reach consensus on the proposal. Then the Core Maintainers have to approve it. The volunteers should therefore expect that agreement in the working group is necessary but does not finish the matter. The same two-stage path applies in reverse, so an official SDK is retired only after working group consensus followed by Core Maintainer approval.